# Runbook: turning on Skill content scanning for a Claude Enterprise organization

Skill content scanning is an automated security check for custom Agent Skills in claude.ai and Claude Cowork. If it is available to your organization, enable it.

**1. Confirm that it applies.** Scanning does not apply to organizations with certain data handling configurations, such as customer-managed encryption keys (CMEK), zero data retention (ZDR) or HIPAA readiness.

**2. Enable it.** In claude.ai, open **Organization settings**, go to the **Policy settings** page, and turn on **Plugin security scanning**.

**3. Note the cutoff.** From that point, Skills that members upload or edit in claude.ai or Cowork are scanned. Skills that were already present are not covered.

**4. Tell members what each result means.**

| Scan state | Effect on the Skill |
| --- | --- |
| Not yet completed | Blocked from use |
| Failed | Blocked from use |
| Passed with a warning | Usable, behind a caution notice |

**5. Identify who can make exceptions.** Some Skills that failed can be allowed by organization owners and by members whose custom role can manage **Libraries**.

**6. Keep manual review running.** A scan looks for signs of malicious behavior, including hidden code execution, your data being transferred to an outside service, and instructions that tamper with Claude's safeguards. It adds to the Skill review checklist, the manual pre-deployment inspection of a Skill's files, scripts and instructions, and is no substitute for it.

**7. Handle Claude API Skills separately.** The setting has no effect on Skills uploaded through the Skills API (`/v1/skills`), and that includes uploads from the Claude Console. For those deployments, rely on the review checklist and on version pinning.